"If anything else could be exposed" is the final case in the leak response for a Claude Enterprise research preview MCP tunnel whose page says "Use connect tokens for this tunnel" or shows a **Beta token**. It covers exposures other than the Beta token, a Tunnels API key, a cluster, a host, or an Owner's account. When one of the compromise cases applies, follow the compromised MCP tunnel response. Otherwise, use the standard steps for responding to a leaked token.